Metabolically active cells have more ribosomes, so a large share of counts from ribosomal protein genes does not always signal a problem in single-cell RNA-seq data. The same share can, however, reflect cell state or contamination. Small-subunit genes begin with 'Rps' or 'RPS', and large-subunit genes begin with 'Rpl' or 'RPL'. The percentage computed from them is called ribosomal content in `scverse_qc_guidelines.md`, the scverse reference in the single-cell-rna-qc skill of Anthropic's bio-research plugin.